"Mistaking building for validating" is an Idea stage challenge described in Anthropic's Founder's Playbook. It is the flow in which a founder has an idea, immediately builds a prototype, and treats the prototype's existence as validation, without ever testing whether the hypothesis is true. The playbook says that until very recently even a basic prototype typically took months. AI now makes it easy for first-time and even experienced founders to jump straight to building and skip validation.